Kofi's agent finished a research job while he was in a meeting, and his script printed only the final verdict. He wants to go back over which tools it called along the way.

A Claude Managed Agents session has an event log that he can read with Anthropic's Python SDK by iterating over `client.beta.sessions.events.list`. The call takes the session ID, a `limit`, and the beta flag. The Claude Cookbook Outcomes guide published May 3, 2026 used `managed-agents-2026-04-01`. Here `session` is the session he created earlier:

```python
import anthropic

BETAS = ["managed-agents-2026-04-01"]
client = anthropic.Anthropic()

for ev in client.beta.sessions.events.list(session.id, limit=1000, betas=BETAS):
    if ev.type == "agent.tool_use":
        print(ev.name)
```

Each event has a `type`. Events of type `agent.tool_use` also carry the tool's `name`, such as `web_search`, `web_fetch`, `write` or `edit`, and its `input`.